**Q: If all I have is a customer's email address, there's a tool in the Richpanel connector for Claude to find them, isn't there? What else can it look up?**

Yes, `get_customer_by_email_or_phone` is among the tools of the Richpanel AI connector in the Claude marketplace. It is one of eleven lookup and analytics tools out of 21 in total:

- Conversations: `get_conversation`, `list_conversations`, `search_conversations_by_customer`, `list_ai_closure_candidates`
- Customers, users and teams: `get_customer_by_email_or_phone`, `get_user`, `list_users`, `list_teams`
- Tags: `list_tags`
- Analytics: `get_available_metrics`, `query_analytics`

The remaining ten tools, including `send_message` and `assign_conversation`, work on conversations and tags in the Richpanel helpdesk.